**A group is missing when sharing a skill in Claude Enterprise**

You choose "Share" on a skill you created (a workflow package for Claude) and the group you want isn't offered. Groups are a sharing option on Enterprise plans only, where the organization's Share with groups toggle must be on. The fix for one absent group lies with an organization owner, so ask them to enable that group's visibility setting, named "Share resources with this group."